No person-months, dates or durations are to be printed from the COCOMO figure in a code-modernization assessment, and its column carries the label "index". The reason given is that COCOMO assumes the productivity of a human team, so the number is good for ranking systems by relative size but not for stating a cost or a schedule. The figure is `2.94 × KSLOC^1.10`, where KSLOC is thousands of source lines, and the rule belongs to the `modernize-assess` command of Claude Code's code-modernization plugin.